**Reference: five `requestOptions` keys in the Claude API PHP SDK**

`requestOptions:` is an array of settings that Anthropic's PHP SDK accepts in two places: on `new Client()`, for the whole client, and on `create()` and the other methods, for one request.

**`'maxRetries'`** sets the retry count, and its default is 2. This key is its home: `new Client()` takes no `maxRetries:` named argument.

**`'timeout'`** is also an array key, with no matching `timeout:` argument on the constructor. The SDK doesn't enforce it, so by itself it changes nothing.

**`'transporter'`** holds the HTTP client, such as a Guzzle client, and a timeout set on that client is enforced. A per-request `'transporter'` is ignored by `createStream()`.

**`'streamingTransporter'`** is the key for a per-request timeout on `createStream()`:

```php
use GuzzleHttp\Client as GuzzleClient;

$streamOptions = [
    'streamingTransporter' => new GuzzleClient([
        'timeout' => 5.0,
        'stream' => true,
        'read_timeout' => 10.0,
    ]),
];
```

The three inner keys are Guzzle options. With `'stream' => true`, `'timeout'` bounds just the wait until the response starts, while `'read_timeout'` bounds a stall partway through the stream. A `'read_timeout'` failure is raised by the HTTP client and not by the SDK. Drop `'stream' => true` and two things change: no output is delivered before the response is complete, and `'timeout'` becomes a limit on the whole stream.

**`'middleware'`** is a list of functions that can alter outgoing requests. Set on the client, it is the right place for an `anthropic-workspace-id` header when the API key isn't scoped to one workspace, because the header then reaches the tool runner and the Managed Agents methods too. The client's `extraHeaders` can't do that job, as those callers substitute their own `extraHeaders`.